**`[PLACEHOLDER]` and `LIMITED DATA` in the litigation-legal practice profile**

`[PLACEHOLDER]` and `LIMITED DATA` are two markers with restricted uses in the practice profile written by the litigation-legal plugin's cold-start-interview skill (anthropics/claude-for-legal). Every `[PLACEHOLDER]` should reflect a deliberate choice by the user to skip a question, not a question that scrolled past. The `LIMITED DATA` footer is for thin seed documents only, meaning the exemplars such as memos and briefs that users upload. It is not for questions the interview never asked. The skill forbids writing a profile with silent gaps.